Henrik's company is adding a second AWS region for its Claude traffic, and the network team has built a VPC endpoint for Amazon Bedrock that it wants used. He considered running a separate gateway per region.

One Claude apps gateway covers both needs. In `gateway.yaml`, he defines one Amazon Bedrock upstream per region, each with its own `region:` and a distinct `name:`:

```yaml
upstreams:
  - name: bedrock-east
    provider: bedrock
    region: us-east-1
    auth: {}
  - name: bedrock-west
    provider: bedrock
    region: us-west-2
    auth: {}
```

The gateway tries them in the order listed. If he later adds a non-US region or an AWS GovCloud (US) region, he needs a `models:` block, which holds per-upstream model IDs. For the private route, he sets `base_url:` on the upstream to the VPC endpoint URL, and a FIPS endpoint is configured the same way.